# How to make a Claude Code mod's `Image` draw inside tmux

A Claude Code mod can show a picture with its `Image` element. Inside tmux, the element falls back to dimmed `alt` text unless several conditions hold. Work through them in order.

**1. Confirm the versions and the layout.** You need Claude Code v2.1.310 or later and tmux 3.3 or later. Claude Code has to run in a tmux pane, because a tmux popup doesn't qualify. The terminal around tmux has to be kitty 0.28 or later, Ghostty, or iTerm2 3.5 or later. iTerm2 adds further conditions on `-CC`, fullscreen rendering and window size.

**2. Turn on two tmux options.** Both `focus-events` and `allow-passthrough` must be `on`. When tmux runs inside kitty or Ghostty, the value `all` is also accepted for `allow-passthrough`. Run the command for each option that isn't yet set as required:

```bash
tmux set -g allow-passthrough on
tmux set -g focus-events on
```

**3. Reattach and restart.** Detach from tmux, attach again, and then restart Claude Code. Another restart is needed each time you attach tmux from a different terminal.

**4. Make the options last.** Put both lines in `~/.tmux.conf` as well, so that they survive a restart of the tmux server.

**5. Check how the mod supplies the picture.** Inside tmux, the picture must arrive as `png` or `rgba` bytes, and a `file` path won't draw. When the mod is someone else's and all the other requirements hold, ask its author to look at this point.

The cases that apply outside tmux still apply inside it. A background session, for example, always shows the `alt` text.